# How to Guard Against Missing Values in Zoom Contact Center Web Code

The file `skills/contact-center/web/examples/app-context-and-state.md` belongs to the contact-center skill of the Zoom plugin, a partner-built Claude plugin kept in the anthropics/knowledge-work-plugins GitHub repository. Its main example, "Engagement-Aware State", has a Contact Center web app hold separate state per engagement. A second snippet, the "Campaign SDK Ready Gate", covers the web Campaign SDK. Both check that a value exists before using it.

**Read the engagement ID defensively.** The ID sits at `engagementContext.engagementId`. Use optional chaining (`?.`) at each level and fall back to an empty string. Here `ctx` is the response from the `getEngagementContext` call:

```javascript
currentEngagementId = ctx?.engagementContext?.engagementId || "";
```

An event payload has the ID at the same path, so a listener uses the same expression with its `evt` argument:

```javascript
currentEngagementId = evt?.engagementContext?.engagementId || "";
```

**Read the status the same way.** The status is found at `engagementStatus.state`, in API responses and in event payloads alike. The example chains through it without adding a fallback:

```javascript
const state = evt?.engagementStatus?.state;
```

**Wait for the Campaign SDK before showing it.** Listen on `window` for the `zoomCampaignSdk:ready` event. Inside the handler, return early when `window.zoomCampaignSdk` is missing, and call `show()` otherwise:

```javascript
window.addEventListener("zoomCampaignSdk:ready", () => {
  if (!window.zoomCampaignSdk) return;
  window.zoomCampaignSdk.show();
});
```

That gate applies two checks in order: the ready event must fire, and the `zoomCampaignSdk` object must be present on `window` at that moment.